**Q: I enabled `eager_input_streaming` on a tool and call `json.loads` on the streamed arguments. Tool arguments from the Claude API are always valid JSON, so I can skip error handling, right?**

No. That setting turns on fine-grained tool calling, which disables the API's JSON validation. Claude might then generate invalid JSON, such as `"word_count": undefined` where a number belongs, and it reaches your application unchecked. Guard the parse in Python:

```python
try:
    parsed_args = json.loads(chunk.snapshot)
except json.JSONDecodeError:
    print("Received invalid JSON, continuing...")
```

Here `chunk` is a streamed event of type `"input_json"`, and `snapshot` is the cumulative JSON received so far. Replace the `print` call with whatever handling suits your application.